**Worked Example: Invisible Modifications in a Tiered Science Lesson**

Suppose a teacher asks Claude, running Anthropic's `k12-lesson-differentiation` skill, to tier a science lesson with three tasks. Rule R6 of the skill's science reference, titled "Invisible modifications," shapes the result: the phenomenon, the investigation and the core explanation task stay the same at every level, and only the supports differ.

**Step 1: the shared material.** All tiers use the same materials and procedure. In the single integrated lesson plan, the phenomenon and the investigation are written once, under "ALL STUDENTS." The Below, At and Above blocks refer to that text without restating it and show only what differs: scaffolds, conferring prompts, extension.

**Step 2: the numbers.** Data sets, numbers and material quantities are copied unchanged to each tier by default. An adjustment for the Below tier is permitted only if the investigative structure is fully preserved.

**Step 3: the Below worksheet.** Task 1 carries a structured observation sheet. Because it is printed on the task, it is an embedded scaffold and counts toward the cap of 1–2 embedded scaffolds per task, as an organizer, sentence support or hint text would. A vocabulary box and a CER (claim, evidence, reasoning) frame at the top of the worksheet are header-level features and do not count. Teacher-side tools, such as conferring prompts or support stations available on request, are also exempt.

**Step 4: the fade.** Task 3 has no observation sheet. The worksheet says nothing about its absence, so lines like "(No template this time)" or "Try it without the frame" are left out. Students meet the task on its own terms.